A contact who has recently left for a new company affects two accounts at once. The new employer becomes a warm intro opportunity, while the relationship at the former employer may shift. That two-sided reading of a recent job change is one of the job/professional signals in the Contact Signals guide, which ships with the contact-research skill of the Common Room plugin, a partner-built plugin that connects Claude to Common Room's MCP server.